Typing `@` in Claude Code opens a file picker whose search, by default, passes over untracked files covered by `.gitignore`. The filter isn't absolute: start a path with `./`, for instance, and an ignored file may show up among the suggestions anyway. To have ignored files included, change the Boolean behind this behavior from `true` to `false` in a user, project, local, or managed settings file. Its name is `respectGitignore`, written as `{"respectGitignore": false}`.